**Q: I carry a lot of parts that only sell now and then. How is the inventory-planner skill supposed to work out seasonality for a SKU with barely any history?**

For items with thin individual history, the inventory-planner skill in Anthropic's Small Business plugin prefers a category-level seasonal factor. The seasonal factor compares the upcoming planning window with the same calendar window last year, and it can be computed per item or per category. The skill's reasoning for choosing the category is stated in one line: "A single SKU's year-ago numbers are noisy; the category's are not." So a sparsely selling part is better sized using the factor for the group it belongs to. Computing any factor still requires at least 400 days of history.